Who controls retention of tracing data from Claude API calls once it has been delivered? The service you selected does, under its own retention and access controls, and the data sits outside Anthropic. Spans from the SDK take a direct path from your environment to your exporter. A HIPAA organization is able to export metadata, even though the feature itself is not HIPAA eligible. These rules describe OpenTelemetry export for `/v1/messages`.